The setup component and the proxy of an MCP tunnel on Claude Platform (research preview) need different outbound paths at different times. The setup component contacts `api.anthropic.com` on 443 TCP while provisioning and while rotating tokens. The proxy, which routes requests inside your network, must reach your upstream Model Context Protocol (MCP) servers at runtime, using whatever ports and protocols you configured.